A Claude skill is a set of written instructions that Claude opens when a job matches it, and there are two ways to make one. You can give Claude the instructions upfront. Alternatively, you can do some of the work yourself and then ask Claude to create a skill that outlines the workflow you just went through, which spares you from doing it all again next time.